# Troubleshooting: "Public cannot be private" when connecting Code Review to GitHub Enterprise Server

**Applies to:** Code Review for Claude Code, the service in which a fleet of specialized agents analyzes GitHub pull requests and posts findings as inline comments. It is available on Team and Enterprise plans and is not available to organizations with zero data retention enabled. This entry concerns repositories on GitHub Enterprise Server (GHES), the self-hosted edition of GitHub.

**Symptom:** During setup, the error "Public cannot be private" appears.

**Cause:** The hostname of your GHES instance does not resolve to a publicly routable IP address. Code Review connects to your server across the internet, so a name that points to an internal or private network address gives it no way to reach the instance.

**Fix:**

1. Check which IP address the GHES hostname resolves to, and whether that address is public or belongs to an internal or private network.
2. Change your DNS records or network configuration so that the hostname resolves to a public IP.
3. Retry the setup.

The retry has to come after the network change, because the requirement concerns the address behind the hostname. As long as the name resolves to a private address, the connection won't work.

**Confirm that you are in the right setup flow:** Self-hosted GHES is supported, but it does not use the steps written for repositories on github.com. It has a separate setup flow of its own, and an administrator with a GHES instance should follow that flow from the start.